A data scientist at a telecom company ran her team's test set once against their customer agents and got a score. A colleague asks how much that number would shift if she simply ran it again, and months later nobody may remember how the run was set up.

Anthropic's single-agent-loop-kit addresses both points in its baseline step. The unchanged system is run as the variant `baseline`, with two or three reps (repetitions) per task, because one rep cannot tell you how much the score moves by chance. Next to the results, Claude keeps a record of how the run was made: the model, the commit, the arguments, and the start and end time. The step's reason is that results folders outlive the session that made them, so whoever opens the folder later needs that record beside the numbers.